Reading an RBAC Group's Claude Code managed settings over the Claude API calls for a specific credential: an Admin API key issued at the organization level and carrying the scope `read:claude_code_managed_settings`. A key of that kind is what the Get RBAC Group Claude Code Managed Settings endpoint accepts. The endpoint sits in the Claude Code Managed Settings API, which is still in beta and open to Claude Enterprise organizations alone.